Upgrading a classic project (a bundle of chats) to the new projects experience archives the classic project and creates a new project with its own `chan_` ID. The chats stay in the classic project. In the Claude Enterprise Analytics API, the upgraded project can then appear under two IDs, one on `/v1/organizations/analytics/apps/chat/projects` and one on `/v1/organizations/analytics/projects`. No field links the two.